**Q: My Kubernetes MCP server offers `k8s.pod_phase_changed` and `k8s.oom_killed`. Can I pass both names as an array and track them with one cursor?**

Not under SEP-3415, the MCP Events extension proposal created 2026-10-05. A subscription covers a single event name, so a client that wants both `k8s.pod_phase_changed` and `k8s.oom_killed` opens two subscriptions with two cursors. A cursor is the opaque, server-defined value that lets a client resume after a disconnect. Allowing `name` to be an array, so that one cursor covers several event types, appears in the SEP only as an option within an open question. The SEP marks a multi-name subscription as wire-breaking if adopted.